Support for API version 2026-10-21 reached the google-cloud-sdk package in Anthropic's TypeScript SDK (anthropics/anthropic-sdk-typescript) as a breaking change, flagged that way in the release notes. The API version's name matches the date of the release that carried it, since that release was also published on 2026-10-21. Its package version number was 1.0.0, the successor to 0.2.0.